A recipe-scaling app runs on Claude Opus 4.5 with thinking turned off. Its prompt opens with "Think about how the baking time changes," and the developer finds the model reacting to that wording more strongly than intended.

With thinking off, Claude Opus 4.5 is particularly sensitive to the word "think" and its variants. The suggested remedy is a change of vocabulary: try "consider," "evaluate," or "reason through." This matters for chain-of-thought prompting, the fallback used when thinking is off, in which the prompt asks Claude to work the problem first and put its final answer in `<answer>` tags for extraction.

The rewritten prompt keeps that structure and swaps the verb:

```text
Reason through how the baking time changes when the recipe is doubled.
Put your final answer in <answer> tags.
```